**Where is the button to create a Compliance Access Key?**

*New to Claude Enterprise. Who can make a key for the Compliance API, and where do they click?*

The organization's primary owner or an organization owner creates it in claude.ai, once the Compliance API is enabled. The steps are:

1. Sign in to claude.ai with one of those two roles.
2. Open the API settings page at `claude.ai/admin-settings/api-access`. In the menus it appears as **API** under **Organization settings**.
3. Locate the **Keys** section and click **Create key**.
4. Give the key a name and pick one or more scopes, which are the permissions it will carry.
5. Click **Create**.

A key made this way covers one organization. The Claude Console is the wrong place to look for this key type.